**When to call off a search for Claude cost savings**

An eval-driven search for a cheaper Claude configuration should end when the top model tier in the grid misses the quality floor at every effort level. That result places the eval at or beyond the capability frontier of the models, so a model upgrade concerns quality, not savings, and the team should report this plainly. Because the top row reveals this condition, the staircase walk's entry doubles as its regime test.